**Anatomy of a Claude Code slash command**

A slash command in Claude Code is a Markdown file whose name is typed after a slash to run it. The plugin-dev plugin in Anthropic's GitHub repository anthropics/claude-plugins-official has a command-development skill, and its file simple-commands.md collects example commands for common use cases. Each example lives in `.claude/commands/` and is invoked by its file name, so `.claude/commands/review.md` runs as `/review`.

The examples share a two-part layout. YAML frontmatter comes first, set between two `---` lines, and draws on four fields across the examples: `description`, `allowed-tools`, `model` and `argument-hint`. The Markdown prompt body follows. The `/review` example uses two of the four fields:

```markdown
---
description: Review code for quality and issues
allowed-tools: Read, Bash(git:*)
---

Review the code in this repository for:
```

The skill marks one point as important: the body is written for Claude to consume, and it is not a message to the user. In its words, "Commands tell Claude what to do, not tell users what will happen." The opening line of `/review` shows this, since it is an imperative addressed to Claude.

The rest of the `/review` body names three areas to examine. Code quality covers readability, maintainability, consistent style and appropriate abstraction levels. Potential issues are logic errors or bugs, edge cases that are not handled, and performance concerns. Best practices means that design patterns are used correctly, error handling is present and documentation is adequate. The final instruction reads, "Provide specific feedback with file and line references."